Marking a backend test as passing in riv2025-long-horizon-coding-agent-demo, an archived Anthropic repository, depends on two files that the coding agent has opened with `Read`. One is the console output in `screenshots/test-id-console.txt`. The other is `screenshots/test-id-result.txt`, which counts only if it includes `RESULT: PASS` together with `VERIFIED_BY: backend-verify.cjs`. As that second string indicates, both files are written when the agent runs the `backend-verify.cjs` script.